**Logged-in sessions and the browser use tool**

Claude's browser use tool (`browser_toolset_20260801`) reads pages that may contain a prompt injection, which is text written to divert Claude from your instructions. To limit what such text can reach, isolate Claude from sensitive data and sensitive actions. Some tasks can't be done without a logged-in session. In that case sign in with a dedicated low-privilege account, and continue to require human confirmation for any action that changes the account.